An HR coordinator switched to Claude Fable once for a difficult workforce analysis. Weeks later she was still using it for short scheduling emails, because each new conversation opened on the same model and she never thought to change it back.

This is how Claude Enterprise behaves by default: the model picker is sticky, so new conversations start on whatever model a member last used. Her admin can change that by turning on "Always start with the default model and effort level" in Organization settings > Models. Every new conversation then starts on the organization's default model and default effort level, where effort level is how much thinking Claude applies to each response.

The switch doesn't lock anyone in. Members can still change both the model and the effort level within a conversation, so the coordinator can pick Fable again for her next hard analysis.